**Q: In the quiet-agent reminder pattern, the nudge is just a fake user message saying "status?", right? Claude Fable 5.2, Claude API.**

**A:** No. In the example "Reminding a quiet agent to send progress updates", the reminder is a turn-scoped system message that asks Claude for a progress update, the short note it writes between tool calls. The application counts tool-calling steps that passed without an update and then sends that message.

The pattern is useful because Claude Fable 5.2 writes fewer updates at higher effort and in long chains of tool calls. Asking for updates in the system prompt is the other remedy.

Progress updates are in beta. To see the text, set `display: "updates"` and send the `thinking-display-updates-2026-08-18` header, since the default `"omitted"` leaves the update's `thinking` block empty.